Some customer questions call for a direct answer with no escalation: for example, a factual, non-sensitive question, or one that official documentation clearly covers. Other signs pointing the same way are agreement among several reliable sources, an answer free of pricing, timelines and commitments, and a history of similar questions answered with confirmed accuracy. This list appears under "Answer Directly When" in the `/customer-research` skill, which ships in the customer-support plugin of Anthropic's knowledge-work-plugins repository.